**Moving a whole team to the company's copy of a plugin**

An IT administrator notices that dozens of engineers have installed the same Claude Code plugin from an outside marketplace. Her team has reviewed a copy and placed it in the marketplace that the company runs. Her draft plan is an email that asks everyone to uninstall the original, install the copy, and re-enter their options.

A managed setting can do the move instead. Claude Code 2.1.352 (December 17, 2026) added `pluginRedirects`, which lets an organization move users from a plugin to a vetted copy in a marketplace that the organization manages. The redirect keeps the plugin's enabled state, so people who had it on or off stay that way, and it keeps the non-secret options. Secret options are not among the things carried over, so her announcement should mention them.